Mei organizes an international engineering forum. One panel needs people translating the speakers live and a few questions for the audience to vote on, and her colleague wants to set both up from code. The partner-built Zoom plugin for Claude documents two matching resources on a session in the Zoom Events API, interpreters and polls, which follow the same pattern: GET lists them and PUT creates or updates them.

```
GET /zoom_events/events/{eventId}/sessions/{sessionId}/interpreters
PUT /zoom_events/events/{eventId}/sessions/{sessionId}/interpreters
GET /zoom_events/events/{eventId}/sessions/{sessionId}/polls
PUT /zoom_events/events/{eventId}/sessions/{sessionId}/polls
```

The interpreter operations are `getSessionInterpreterList` and `updateSessionInterpreters`. The poll operations are `getSessionPolls` and `updateSessionPolls`. Mei's colleague uses PUT both for the first setup and for later edits, since one call handles creating and updating.